**The claude-md-improver skill: purpose and structure**

The claude-md-improver skill belongs to the CLAUDE.md Management plugin, found at `plugins/claude-md-management` in the GitHub repository anthropics/claude-plugins-official. A CLAUDE.md file holds project context for Claude Code, and the skill audits, evaluates and improves these files across a codebase so that Claude Code has optimal project context. It scans for every CLAUDE.md file, evaluates each one's quality against templates, outputs a quality report and then makes targeted updates. The templates are organized by project type and kept in the skill's `references/templates.md` file.

The frontmatter at the top of the skill's `SKILL.md` states when it applies and which tools it lists:

```
name: claude-md-improver
tools: Read, Glob, Grep, Bash, Edit
```

Its description field says to use the skill when a user asks to check, audit, update, improve or fix CLAUDE.md files. It also applies when the user mentions "CLAUDE.md maintenance" or "project memory optimization".

Work proceeds through five phases in a fixed order:

1. Discovery finds the CLAUDE.md files in the repository.
2. Quality Assessment evaluates each file against quality criteria.
3. Quality Report Output presents the results to the user.
4. Targeted Updates proposes specific additions.
5. Apply Updates makes the approved changes.

The skill is able to write to CLAUDE.md files, and it says so in bold near the top of its instructions. Two rules govern that ability. Claude is told always to output the quality report before making any updates, and it is told to ask the user for confirmation before updating.